A logging wrapper around the Claude Enterprise Spend Limits API has duties on both sides of a call. On the way out, it should make sure the `anthropic-version` header is present, since every request needs it. On the way back, it can parse failures as it would other Claude API errors, because the shape is the standard one. The item worth saving from an error body for a support ticket is `request_id`.